**Confirming that plugin files exist from inside a command**

A Claude Code plugin command can confirm that the files it depends on are present by running `test` through the inline bash syntax and echoing a word for each outcome. For a configuration file chosen by the first argument (`$1`) and for a build script, both under the plugin path `${CLAUDE_PLUGIN_ROOT}`, the lines look like this:

```markdown
!`test -f ${CLAUDE_PLUGIN_ROOT}/config/$1.json && echo "FOUND" || echo "NOT_FOUND"`
!`test -x ${CLAUDE_PLUGIN_ROOT}/scripts/build.sh && echo "EXISTS" || echo "MISSING"`
```

These two checks appear in `build-env.md`, a sample from the command-development skill of the plugin-dev plugin in anthropics/claude-plugins-official.